**Am I right that packaging isn't the end of the road, and there's still a step after the skill has been handed over?**

Yes. The skill creation process laid out by the skill-creator skill in Anthropic's anthropics/financial-services repository ends with Step 6, called Iterate, which follows packaging in Step 5. After testing the skill, users may request improvements. The skill-creator guidance notes that such requests often come right after someone has used the skill, while they have fresh context of how it performed. Those improvements are made by updating SKILL.md, the skill's instruction file, or its bundled resources, and then testing again.